A developer who wants an Opus model listed for Messages API classifier refusals regardless of platform has two choices out of three. These refusals are the responses sent when a safety classifier declines a request. One Opus version drops out because neither Microsoft Foundry (hosted on Azure) nor Amazon Bedrock lists it, and that version is Claude Opus 5.6. The two that every platform lists are Claude Opus 5.5 and Claude Opus 5.